**Q: A colleague mentioned a `builtin_websearch_call` event, but our collector never receives one. Why not, and would it show the query?**

Your log level is probably still at its default. In Claude Desktop on third-party (3P), the built-in `websearch` server emits `builtin_websearch_call` on the desktop application's own stream, and the app exports it only when `otlpDesktopLogLevel` is `info` or `debug`. At the default `error` level, the event isn't exported.

The event never contains the query text. It reports the search provider, query length, result count, duration, and status. For the text itself, add `toolDetails` to `otlpContentCapture`, which includes the tool input for the search's `tool_result` event, with long values truncated.